**A pairing session: why the key file disappeared after a Compose upgrade**

Two engineers are looking at a self-hosted Claude Managed Agents server on Docker Compose, freshly upgraded, that no longer sees its key file.

**Ines:** `gcp-key.json` is beside `docker-compose.yml`, and the variable has its value in `.env`. What else is there?

**Tomas:** Open `docker-compose.yml`. An upgrade swaps that file for the new release's copy, so our edits aren't in it. We should have repeated them before starting the new stack.

**Ines:** Which edits?

**Tomas:** Two. The variable's name belongs in the `environment:` list of the `cma-server` service, since the container receives only the variables listed there. The file also needs its entry in the `x-server-mounts` list:

```yaml
- ./gcp-key.json:/etc/cma-server/gcp-key.json:ro
```

**Ines:** And the value in `.env` is `./gcp-key.json`?

**Tomas:** No, use `/etc/cma-server/gcp-key.json`, the path after the first colon. That's the file's location inside the container. The same path applies when a setting names the file instead of a variable.

**Ines:** Pasting the key into `compose.config.yaml`, the settings file, would spare us these edits.

**Tomas:** Credentials never go there. The server gets them from environment variables or from the identity that the cloud attaches to the host.

**Ines:** I've restored both edits and corrected `.env`. Shall I run `docker compose restart cma-server`?

**Tomas:** That command is for changes to `compose.config.yaml`, and it won't reread `.env`. Run `docker compose up -d`. And whenever you do use a restart, check `docker compose ps cma-server` for `healthy`, because the restart succeeds even if the server can't start.